Subagents are specialized AI assistants that have their own context windows, custom system prompts and specific tool permissions. Anthropic's "Skills explained" guide, dated March 5, 2026, lists them as available in Claude Code and the Claude Agent SDK. A subagent handles a discrete task independently and then returns its results to the main agent.